Google Drive files that a user adds to a Claude chat or project reach Claude as text versions. Google Docs are converted to Markdown, without the images in the document. Google Sheets are converted to CSV, with every tab included. Google Slides are converted to plain text. Google caps exports of Docs, Sheets, and Slides at about 10 MB, and for a file over the cap Claude receives its name and details but not its content.